Getting a real court document through a WhatsApp chat, then receiving it translated and summarized, "has been transformative" for early users in India, according to the head of the nonprofit behind the service. Those users were also "very surprised that this is accessible on WhatsApp," he said, and early feedback has been strong. The speaker was Utkarsh Saxena, who co-founded and leads Adalat AI as CEO, and the service is Adalat AI's national case information helpline, built on the Claude API.